`Anthropic.BadRequestError`, `Anthropic.AuthenticationError`, `Anthropic.RateLimitError` and `Anthropic.APIError` are among the error classes in the Claude TypeScript SDK (`@anthropic-ai/sdk`). Each marks a kind of failed Claude API call:

| Class | Situation |
|---|---|
| `Anthropic.BadRequestError` | The request was bad |
| `Anthropic.AuthenticationError` | Authentication failed, for example an invalid API key |
| `Anthropic.RateLimitError` | The caller is rate limited and should retry later |
| `Anthropic.APIError` | The general API error class |